A hydrologist named Pieter had no admin rights on his work PC. When his research app brought up a Windows prompt for administrator approval, he wondered whether declining it would block his R models of river flow.

It wouldn't have. On Windows, the Claude Science desktop app leads Windows to ask once for administrator approval, and that approval is optional. Granting it lets Command Prompt scripts and git run inside cells, and lets PowerShell cells change folders. Python and R cells work without it, so Pieter could skip the request and keep modelling in R. He would have needed the approval only to run git or a Command Prompt script in a cell, or to change folders from PowerShell. Access to this standalone app ended on December 16, 2026 (January 8, 2027 for Enterprise), and Claude Science is now in Claude.